"Support escalation with media" is the third Android scenario listed in the video-sdk skill of the Zoom plugin, a partner-built Claude plugin hosted in Anthropic's knowledge-work-plugins GitHub repository. In it, a customer support app escalates an interaction from chat to live video. The session's context and metadata are carried over from the CRM (customer relationship management) record. It is one of five high-level scenarios given for the Zoom Video SDK on Android.